A clinical reviewer should be able to check values extracted from a clinical note line by line, and in seconds, before the structured JSON is handed off. Making that possible is the stated goal of the review-output step, Step 4, in clinical-note-extract. That skill performs structured extraction from clinical notes and is published by Anthropic as part of the healthcare plugin in the GitHub repository anthropics/healthcare.